# How to set up a morning dashboard check with Claude Tag

These steps give an on-call Slack channel a recurring status post from Claude Tag, with one line for each service.

**1. Confirm the channel's connections.** The check needs a Monitoring connection such as Datadog, Sentry or PagerDuty. It is required, since Claude reads dashboards and alert state through it. Ask in the channel:

```text
@Claude what can you access from this channel?
```

If Monitoring is not among the connections, an admin can add it.

**2. Post the schedule.** A single Slack message in the channel that receives your alerts creates the standing check:

```text
@Claude every morning at 7, check the service dashboards and post one line per service: green, or what's off and since when.
```

From then on, Claude posts every morning.

**3. Keep the output format in the message.** If you adapt the prompt, still state the shape you want the report to take. In the example, "one line per service" does that job. Naming the format as part of the schedule makes every post read the same way.

**4. Exclude alerts you already ignore.** Open the channel's **Configure** page and find the **Channel instructions** field. Write down the alerts that your team already treats as false alarms there, and Claude skips them in its checks.